Dana is comparing several Claude models on research questions, and her script uses a single model variable for both answering and scoring. Each time she changes it, the judge changes too, so she cannot tell whether a score moved because of the answers or the scoring.

The agentic search harness in the Claude Cookbook notebook published on June 25, 2026 separates the two roles. The model under test is `claude-sonnet-5-5`, and the grader, the model that scores the final answers, is `claude-opus-4-6`. In Python:

```python
MODEL = "claude-sonnet-5-5"
GRADER_MODEL = "claude-opus-4-6"
```

The grader is held fixed so that scores stay comparable across the models under test. Dana splits her variable in two, changes only `MODEL` between Messages API runs, and leaves `GRADER_MODEL` the same for every run she compares.